**Q: I set `ending_date=2026-03-31` expecting all of March, but the 31st seems to be missing. Also, what happens if I leave the end off?**

The end of the range is exclusive, so all of March needs `ending_date=2026-04-01`. On the beta Claude API endpoint Get Project Usage (`GET /v1/organizations/analytics/projects`, for Claude Enterprise organizations with a `read:analytics` key), `ending_date` is a UTC date in YYYY-MM-DD format and is only valid together with `starting_date`. It can be at most today and at most 366 days after `starting_date`.

If you omit it, it defaults to today. That default is resolved once, when the first page is served, and reused for the rest of the pagination sequence, so the range stays fixed while you page through results.